After turning on caching for its tool definitions, the team behind a recruiting assistant checks two numbers. The bill for repeated Claude API requests has fallen. The context window, however, is just as full as before, and long candidate searches still come close to the limit. Someone files it as a bug.

It is working as designed. Prompt caching on Claude Platform lowers what you pay for tokens such as repeated tool definitions on subsequent requests. It does not shrink the number of tokens in Claude's context, so cached definitions occupy the same space as uncached ones.

To free room, the recruiting team needs a different approach alongside caching. Tool search keeps definitions out of context until Claude asks for them, context editing removes old `tool_result` blocks, and programmatic tool calling keeps intermediate results out of the history.